Prompt caching gets three lessons in a row on Claude Academy: one on the feature itself, one on its rules and one showing it in action. Alongside them are lessons on extended thinking, image support, PDF support, citations, and code execution together with the Files API. A developer looking for any of these topics should open the "Features of Claude" section in the course "Building with the Claude API".